**Q: I'm skimming the tool list for the Navan plugin in the Claude marketplace and the names are long. Is there a pattern to how they're organized?**

There is. Every tool name in the Navan listing starts with one of four prefixes: `company___user_`, `expense___admin_`, `expense___manager_` or `expense___user_`. Each prefix has three underscores after its first word, and the operation name follows it, as in `expense___admin_searchTransactions`.

The distribution is uneven. Of the 24 tools listed, 18 carry the `expense___admin_` prefix, which makes admin tools the large majority. Three tools begin with `expense___manager_`, two begin with `company___user_`, and one, `expense___user_attachReceiptToTransaction`, begins with `expense___user_`. Some operation names recur under different prefixes: `getTransactionDetails`, for example, appears in both an admin and a manager version.